An IT director at a logistics firm has a list of requests from non-engineering teams. They want an assistant that works with files on their computers, reaches into the company's messaging and office tools, follows approved repeatable procedures, and produces a weekly report without being asked each time.

The Claude product lineup includes Chat in Claude.ai, the API, Claude Code, and Claude Cowork, and Cowork is the one that matches this list. For enterprises, four things in combination set it apart:

- Local file access, which requires the Claude Desktop app.
- Connectors to tools that teams already use, such as Slack, Google Workspace, and M365 (Microsoft 365).
- A plugin ecosystem of repeatable workflows that the organization can curate and govern.
- Scheduled tasks that run on a cadence.

The weekly report maps to a scheduled task, and the approved procedures map to curated plugins.